**List Organization Rate Limits (Claude API, beta)**

List Organization Rate Limits is an endpoint in the beta organization reference of the Claude API. It is called with the HTTP method GET on the path `/v1/organizations/rate_limits`:

```
GET /v1/organizations/rate_limits
```

The endpoint lists the Messages API rate limits for your organization. The same Rate Limits reference page also defines two beta objects, `BetaOrganizationRateLimit` and `BetaOrganizationRateLimitValue`.